From her laptop, a DevOps engineer at a marina-berth booking service is about to test whether the agent server can use its secret manager. Her laptop isn't where the server runs.

The self-hosted Claude Managed Agents command `validate-store`, which creates, reads and deletes a test secret under the server's prefix, belongs where the server runs, with the server's environment. The form depends on the install.

On a host:

```bash
./cma-server validate-store -config /etc/cma-server/config.yaml
```

With Docker Compose, inside the server's container:

```bash
docker compose exec cma-server /opt/cma-server/bin/linux_amd64/cma-server validate-store -config /etc/cma-server/config.yaml
```

On Arm, `linux_amd64` in that path becomes `linux_arm64`. On Kubernetes, the same command runs as a Job under the server's service account. In each case, a passing run ends with a line that says `pass` and exits with code `0`.